**Error names for the tool-use and compaction caps? And do they kill running scripts?**

In Claude Managed Agents (beta), hitting the tool use limit gives `tool_use_limit_reached_error`, and hitting the compaction limit gives `compaction_limit_reached_error`. Both stop the turn, but on the primary thread of a session with async tools neither one shuts down the scripts through which the agent calls its tools. An open script can still make new calls, and the next message you send leaves the scripts open. Interrupt the agent if you want them ended. A subagent's thread behaves differently: after either stop, the next message to that thread ends scripts, provided it arrives before the thread goes idle, and it spares scripts that wait only on you.